**Your retrieval in, cited text out**

Teams that already run a lookup over their own content need a way to hand the matches to Claude and learn which text the answer cited. On the Claude API the work divides in two. The application fetches the passages and sends them with the request. The response then reports the cited text on its text blocks, which the Anthropic Go SDK exposes as `Citations` on `TextBlock`. The content block that carries the developer's passages into the request is `search_result`.